**If I ask Legal Builder Hub's customize command to change a setting, does it just overwrite my config on the spot?**

It is not supposed to. The `customize` skill in Anthropic's Legal Builder Hub plugin gives Claude a sequence in which the write comes last: show the current value, ask for the new value, explain what changes downstream, confirm with you, and only then write the change to the config. A guardrail in the same skill limits Claude to one change at a time and tells it not to re-ask the whole cold-start interview. After a change is written, the skill has Claude ask whether there is anything else, so further adjustments can follow one by one.